**Creation-time access checks for Claude Managed Agents sessions on Google Cloud**

A Claude Managed Agents session on Claude Models on Google Cloud (Anthropic managed) has its access checked at creation. The check isn't repeated while the session runs, and the same rule covers deployments. As a result, revoking Google Cloud access from the identity that created a session leaves that session running. Ending the work takes a separate action, which begins with sending the session a `user.interrupt` event. The offering is the Anthropic-run Claude API that customers reach through their Google Cloud project.